A developer on a hotel-booking backend switched the route for her internal MCP server from plain HTTP to an `https://` address. Nothing in the proxy's settings yet says which certificate authority should vouch for that server.

The proxy for MCP tunnels on Claude Platform (research preview) needs an explicit trust anchor for any `https://` upstream, meaning the MCP server a route forwards to. Two fields supply one, and at least one of them must be set:

- `upstream.tls.ca_file` names a CA bundle for validating upstream TLS. It has no default value.
- `upstream.tls.include_system_cas` also trusts the system CA bundle. Its default is `false`.

With both at their defaults, the proxy has nothing to validate the upstream certificate against. If the company's own CA issued the certificate, she points `upstream.tls.ca_file` at that bundle. If the issuer is in the system bundle, she can set `upstream.tls.include_system_cas` to `true`.